The fields `expires_at`, `reverts_to` and `spend_limit_increase_request_id` are not at the top level of the example spend limit returned by the Claude API's beta Get Spend Limit endpoint (`GET /v1/organizations/spend_limits/{spend_limit_id}`). The first is a timestamp such as `"2019-12-27T18:11:19.117Z"`, and the second is an object such as `{"amount": "50000", "type": "amount"}`. All three are grouped inside the object named `auto_raise`.